**What `ANTHROPIC_WORK_SECRET` delivers**

`ANTHROPIC_WORK_SECRET` is the environment variable that gives a worker inside a per-session sandbox the secret Anthropic issued for its session, in self-hosted Claude Managed Agents (beta). The name is the same whether `ant beta:worker poll --on-work` or the Python, TypeScript, or Go SDK poller claimed the work. A spawn script called through `--on-work` can fill it from the work item JSON on standard input:

```bash
ANTHROPIC_WORK_SECRET="$(jq -r '.secret // empty')"
export ANTHROPIC_WORK_SECRET
```

The agent's commands can read the value. Pass it to no sandbox other than the one serving that session, and never log it.